`--name` sets the display name of a Claude Code background session started with `claude --bg`. The name you supply replaces the auto-generated one in agent view, the screen opened with `claude agents` that lists background sessions and is in research preview.

```bash
claude --bg --name "flaky-test-fix" "investigate the flaky SettingsChangeDetector test"
```

Here the session is shown as `flaky-test-fix`, and the final quoted string is the prompt it works on.